A task started from **New** in Claude Desktop, deployed with an organization's own model provider, sometimes receives only one folder plus the Cowork project's files. That happens if a link or another app has opened New at a project's folder since Claude was started, if a link gave words of the message, or if the folder is one that has to be added again. When two projects share a first folder, the task gets that folder alone, and Claude isn't told. To use another folder, add it to the task or start the task from the project's page.